MCP tunnels, announced in research preview on the Claude Platform, let agents reach Model Context Protocol (MCP) servers inside a private network without exposing those servers to the public internet. The customer deploys a lightweight gateway that makes a single outbound connection. Anthropic describes the setup as having no inbound firewall rules and no public endpoints, with traffic encrypted end to end.